Every quarter, a risk manager at an engineering consultancy assembles a report on Claude use by emailing department heads. He also wants to know which automations run on their own and which connections can change data. The firm uses Claude Enterprise.

Two governance integrations built on the Claude Compliance API fit. Airia provides policy enforcement, automated compliance reporting and continuous audit trails across Claude usage, which addresses the hand-built report. Alignmt AI turns Compliance API activity into a risk-scored inventory of every AI resource. It surfaces autonomous automations, write-capable connectors and sensitive-data exposure, with provenance on every fact and human attestation for what evidence can't resolve.

He asks the Primary Owner to enable the Compliance API in Organization settings > API, since only that role can. An access key is created with "+Create key", and the instance is connected to the chosen platform.